**Strange timing: we uploaded our findings twenty minutes ago, and now a notice says Anthropic found no response. Did our upload fail?**

Not necessarily. In Enterprise Frontier Safeguards (beta), a Safety Notice with `kind.type` set to `response_requested` can report that there's no valid response for the case in `case_ids` and ask for the file before `respond_by`. Its `message` can read:

```json
"message": "Anthropic has found no valid response to the Case in case_ids. Review the Case and write your response file before the time in respond_by. If you wrote a valid response file in the last hour, ignore this notice."
```

If your notice has that last sentence, twenty minutes falls inside the hour. The exception covers valid files only, and Anthropic doesn't flag invalid ones, so verify yours against the validity rules before you dismiss the notice.